A URL that Claude opens in Claude Desktop's iOS Simulator reaches Claude Code's OpenTelemetry export partly masked. Host and path remain readable and query parameter names may remain, but query values and the fragment become `redacted`, and an embedded user name and password are dropped. Only the scheme is sent when the URL uses `file:` or has no host. On `open_url` calls, this data appears in `sdk_host.url` and `sdk_host.url_scheme` on the `claude_code.host.mobile_simulator.action` event, available in Claude Code v2.1.213 or later.